**Hi! Newbie question. One of our team leads should run her own Workspace in the Claude Console, but I don't want her running the whole organization. Is that possible?**

Yes. In the Claude Console, organization-level roles serve as a baseline, and Workspace roles can grant additional permissions on top of that baseline. A person can be a User at the organization level and still be granted Admin permissions within specific Workspaces.

For your team lead, that means keeping her organization role as User and giving her Admin permissions in her Workspace only. Making her an organization Admin would go much further, because organization Admins automatically receive Workspace Admin permissions in all Workspaces and can manage users and their role assignments.